Helen owns a recruiting agency and is the Primary Owner of its Claude Team plan. The signing certificate from the agency's login provider expired while "Require SSO for Claude" was on, so nobody can get in to replace it. She wonders what asking for help will accomplish.

Every sign-in option routes through single sign-on (SSO) in this state, so Helen contacts Anthropic Support from her Primary Owner email address. An Owner's address also qualifies. Support first verifies her ownership of the organization, then helps her regain access.

Correcting the configuration remains the agency's job. Once back in, Helen opens claude.ai/admin-settings/organization and clicks "Manage SSO". Because her connection uses SAML, she clicks "Edit" in the Metadata configuration section, updates the certificate information, saves, and clicks "Test sign-in".